TTFT abbreviates time to first token, a metric of language model performance. Its clock starts when the model receives a prompt and stops when the model generates the first token, or smallest unit, of its output. A smaller TTFT value indicates that the model can begin producing its response sooner. The metric is a general one that applies to Claude and to other language models.